`zoom-rest-api + zoom-mcp` is the combined route in the decision matrix of "APIs vs MCP Routing", a guide in the partner-built Zoom plugin for Claude. It applies when the primary requirement is high-volume production automation plus AI assistant workflows. On this route, the guide says to keep core actions in the Zoom APIs and to expose curated tool surfaces via MCP (Model Context Protocol).